Priya runs the monitoring stack at a logistics company. Logs and traces from every internal system flow into one observability platform, and she wants the activity of the Claude add-in that planners use in Excel and Word to land there too, stored for as long as she decides.

Office agents support this through a custom OpenTelemetry (OTEL) collector, an endpoint that her organization runs to receive trace data. Full audit telemetry from Office agents is routed to it, which gives the company complete control over retention, encryption, and integration with its SIEM or observability platform.

The option is open to Claude Enterprise organizations and to direct-provider deployments on Amazon Bedrock, Google Vertex AI, or a gateway. Setup depends on how the organization authenticates: Claude Enterprise administrators use the Claude.ai admin console, while direct-provider deployments use a manifest parameter, an Entra ID directory extension, or a bootstrap endpoint.